**All requests time out with the timeout set to zero**

A value of `0` for `API_TIMEOUT_MS` is meant to turn off Claude Code's request timeout. If each request nonetheless ends in `Request timed out`, the installed version is the thing to look at. On releases before v2.1.305, the remedy is either updating Claude Code or giving `API_TIMEOUT_MS` a positive number. To learn whether your installation falls below that version, run `claude --version`.